Managed vaults in Claude Managed Agents protect the credentials that agents use to log in to outside services. Examples include OAuth access and refresh tokens, API keys and personal access tokens. Shahboz Ibragimov, an Anthropic business development representative in Japan, described three properties of his own setup on October 16, 2026: each agent's deployment uses only the vaults its job needs, the agent never sees the credentials, and he can revoke access in one step.